**Q: I want a fast Claude model doing most of the work in my agent, but it would help if it could ask a smarter model when it needs direction. Does Claude Platform have something for that?**

That pattern is the advisor tool. It involves two roles. The executor is the faster model that carries out the task, and the advisor is a more capable model that the executor can consult. The consultation happens mid-generation, while the executor is still producing its response. What the executor gets back is either a plan for approaching the work or a course correction for work already under way. A coding agent, for example, could run on the faster model and turn to the advisor for a plan on a hard refactor.